Suppose a strict tool (one marked `strict: true`) gets a 400 error after its code moves to Claude Sonnet 5.6, and the schema includes keywords from outside JSON Schema. That model rejects most such keywords for both strict tools and structured outputs. Strip them out. Where a field was marked `nullable`, list its old schema next to `{"type": "null"}` inside `anyOf`:

```json
{ "anyOf": [{ "type": "string" }, { "type": "null" }] }
```

Making this fix to a tool in the middle of a live conversation edits earlier turns, and Claude Sonnet 5.6 returns errors for such edits by default.